The Code of Practice complaints form is Anthropic's channel for rightsholders who have concerns under the EU AI Act Code of Practice. It is found on Anthropic's EU point of contact page. Anthropic lists it separately from the notice process for reporting that someone using Claude is infringing a copyright, where notices are submitted through a form or by mail to the Legal / Copyright Agent.